Librarians use a Claude API tool that cleans up messy catalog records. Its maintainer wants to choose between two strong candidate configurations and plans to reuse the test suite from launch. The latest results file shows the current setup at 96%.

Before running the comparison, he should check difficulty headroom, which is the room an eval leaves between the baseline score and the ceiling. When results already exist, the check is to look at their spread. A baseline of about 95% or higher means the eval cannot discriminate at the top, so the best systems will look alike on it.

At 96%, this suite falls in that range and cannot tell him which strong candidate is better. The other end of the spread matters too: if everything scored around 0%, a case or grader bug would be more likely than an impossible task.